# Glossary: Claude Admin API project tag terms

These entries cover the beta project tag feature of the Claude Admin API.

**Beta header.** Requests use `ce-project-tags-2026-10-09`.

**Base path.** Every path below is relative to `https://api.anthropic.com/v1/organizations/apps`.

**Tag key.** The name side of a tag. An organization can have 64 active tag keys. List Project Tag Keys (`GET /project_tag_keys`) returns them, and Get Project Tag Key (`GET /project_tag_keys/{project_tag_key_id}`) returns one.

**Value list.** The values kept on a tag key, capped at 250,000 active values. List Project Tag Values reads the list and Add Project Tag Value extends it. Both use `/project_tag_keys/{project_tag_key_id}/values`, with `GET` and `POST` respectively.

**Project tag.** A tag key and a value attached to a project. Once a request finishes, the project may hold no more than 16 tags, and tags belonging to archived tag keys count toward those 16.

**Get Project Tags.** The read request for one project, `GET /projects/{claude_project_id}/tags`.

**Update Project Tags.** The request that sets or removes tags, `POST /projects/{claude_project_id}/tags`. It can name up to 64 tag keys, and keys named for removal are part of that count. Its response contains all of the project's tags.

**`write:project_tags`.** A project tag scope for an Admin API key. A key that holds this scope and nothing else can still see a project's tags, since every request that sets or removes tags returns the complete set.

The number 64 appears twice with different meanings: it is the organization's ceiling on active tag keys and also the most tag keys that a single request to set tags can name.